# Questions and answers about the lessons in "Claude on Google Cloud"

These questions concern three modules of "Claude on Google Cloud", the Claude Academy course on Claude through Google Cloud's Vertex AI.

**Does the course teach BM25?**
Yes. "BM25 lexical search" is a lesson in the Retrieval Augmented Generation (RAG) module. Before it come text chunking strategies, text embeddings, "The full RAG flow" and "Implementing the RAG flow". After it come a multi-index RAG pipeline, reranking results and contextual retrieval.

**Where does the web search tool appear?**
It has a lesson in "Tool use with Claude", not in the RAG module. Other tool-specific lessons in that module cover the batch tool, the text edit tool and tools for structured data.

**What else does the tool use module include?**
It takes learners through tool functions and tool schemas, then handling message blocks and sending tool results. Multi-turn conversations with tools and using multiple tools are covered too.

**Can I learn to grade a prompt's results there?**
The "Prompt evaluation" module covers two approaches to grading in separate lessons, one on model-based grading and one on code-based grading.

**I have no test data for an evaluation. Is that addressed?**
"Generating test datasets" is a lesson in "Prompt evaluation". It falls between the lesson on a typical eval workflow, where "eval" is short for evaluation, and the lesson on running the eval.

**In what order are these three modules listed?**
Prompt evaluation is the second module of the course, tool use is the fourth, and RAG is the fifth.